Specter's plugin for Claude, which researches companies, founders and investors, includes four tools for lists and two for saved searches. The list tools are:

```
create_list
delete_list
get_lists
get_list_items
```

The saved-search tools are:

```
create_saved_search
delete_saved_search
```

Specter's marketplace listing says users can build lists of companies and people and revisit saved searches to discover new matches, all within a Claude conversation.